An endpoint whose speed depends entirely on a cache slows down sharply when something empties or bypasses that cache, because lookups land on the slower database query behind it. Nothing throws an error, so the slowdown can go unnoticed. A made-up case shows this with a 40ms SKU availability endpoint that becomes a 500ms one without its cache; the trigger there was Redis being restarted during maintenance. That case is the sample incident INC-2190, seeded as past history for the fictional e-commerce stack in the "Ship Your First Managed Agent" workshop in Anthropic's cwc-workshops repository.